To keep its database small, a warehouse shift-scheduling agent on Claude Fable 5.1 saves only the visible text of each reply and rebuilds assistant turns from that text on the next request.

This changes the history that the Claude API returned. With Claude Fable 5.1 the history should be append-only: each assistant turn goes back exactly as returned, thinking blocks included, and earlier turns are not edited between requests. The reason is the API's prefix check, which passes a thinking block only while the system prompt, tool list and all earlier messages are unchanged.

In the Python SDK, the agent stores the whole `response.content` and adds new turns after it:

```python
messages.append({"role": "assistant", "content": response.content})
messages.append({"role": "user", "content": "Now plan the weekend shifts."})
```

Whatever the database keeps should reproduce that content unmodified.